# Anthropic's Three Web Robots

Anthropic operates automated programs, called robots or bots, that visit public websites. It follows the industry practice of using such robots for three jobs: gathering public web data for model development, searching the web, and fetching pages at a user's direction. Each job has its own robot. The split exists for transparency and choice, since a website owner can see which kind of access is happening and can allow one robot while limiting another.

**ClaudeBot** collects web content that could potentially contribute to training Anthropic's generative AI models, with the aim of making them more useful and safer. A site that restricts ClaudeBot signals that its future materials should be left out of Anthropic's AI model training datasets.

**Claude-User** works on behalf of people using Claude. When someone asks Claude a question, Claude may access websites through the Claude-User agent. If a site disables it, Anthropic's system cannot retrieve that site's content in response to a user query, and the site may become less visible in user-directed web search.

**Claude-SearchBot** navigates the web to improve search quality. It analyzes online content so that search responses are more relevant and accurate. Disabling it stops Anthropic's system from indexing the site's content for search optimization, which may lower the site's visibility and accuracy in user search results.

The control point for all three is robots.txt, the file in a site's top-level directory that holds instructions for crawlers. ClaudeBot, Claude-User and Claude-SearchBot respect "do not crawl" signals by honoring the industry standard directives written there.